To register a plugin marketplace through Claude Code settings, you write its source object yourself and file it under the marketplace's name. For a git repository followed at its `main` branch, that object has the type `git`, a `url`, and a `ref`. It goes inside a `source` key, and the name-to-object map that holds it is `extraKnownMarketplaces`:

```json
{
  "extraKnownMarketplaces": {
    "your-marketplace": {
      "source": {
        "source": "git",
        "url": "https://git.example.com/your-org/your-marketplace.git",
        "ref": "main"
      }
    }
  }
}
```